**Tag writes in the Admin API: what repeats, what batches and what fails together**

Project tags classify Claude Enterprise usage and cost. Each tag is a tag key, such as `team`, plus a value, such as `research`, placed on a claude.ai project. The Admin API, in beta for eligible organizations under `ce-project-tags-2026-10-09`, offers two kinds of write, and they behave differently.

The first adds a value to a tag key's list. It handles one value per request, and bulk loading is done in claude.ai, where an owner imports a CSV file from the tags page. Sending the same value twice does no harm: the existing entry comes back unchanged. The reply's `archived_at` field deserves a look, since a timestamp there marks the value as archived.

The second sets or changes a project's tags, and it can carry several at once. In Python:

```python
client = anthropic.Anthropic()

project_tags = client.beta.organization.apps.projects.tags.update(
    "claude_proj_01KGp4eZNug9ri4kE35RSppq",
    tags={"cost_code": "CC-4410", "team": "research"},
)
```

The keys of the `tags` map are tag key names, never tag key IDs. Tags omitted from the map keep their values. The request succeeds or fails as a whole, so a refusal of `cost_code` would leave `team` unchanged as well. On success, the `project_tags` object gives the `claude_project_id` and the project's complete set of tags, including those the request didn't mention.

Such writes have wide scope. An Enterprise Admin API key goes further than a person does, and private projects are among those whose tags it can read and set.